**Can reasoning really decide which tool call comes next? Show me a trace.**

*I'm skeptical. I've always hard-coded the sequence of lookups.*

Anthropic's inventory agent (Claude API, `claude-opus-5-6`, adaptive thinking) hard-codes no sequence. The question names only product MUG-7. Part of the sample output:

```text
[tool_use] MUG-7
[thinking] 140 units at 45 a week is about 3 weeks. I need the lead time for SUP-2.
[text] Stock covers about 3 weeks. Next, I'll check the supplier.
[tool_use] SUP-2
[thinking] The lead time is 4 weeks, so there's a gap of about 1 week.
```

The first record shows 140 in stock, 45 weekly sales and supplier SUP-2. Claude thinks about that result, which is interleaved thinking, and requests the supplier. The 4-week lead time then gives a gap of about 1 week. The records are invented, and the thinking and answer text are illustrations.